**A teammate told me to pick "Not copied to your storage", but I don't see that option. Am I in the wrong place?**

On Claude Platform, the option sits under **Safety Case and Transcript storage** on the workspace's Data retention page. Selecting **Not copied to your storage** there lets you save an Enterprise Frontier Safeguards (beta) workspace with only **Sealed Safety Data storage** set, which is useful when Anthropic refuses your bucket for Transcripts and Safety Cases.

The page doesn't always offer that choice, so you may be in the right place and still not see it. In that case, contact your Anthropic account team.